**A removed ability came back**

Last quarter, Fatima stopped Claude from posting in Teams at her travel company by revoking ChatMessage.Send, ChannelMessage.Send and Chat.Create. This week a colleague repeated the administrator approval while troubleshooting, and Claude can send messages again.

This is how Claude's Microsoft 365 connector behaves for work or school accounts: running admin consent again in Microsoft Entra adds back every permission the connector requests. Fatima must revoke again any permission she still wants removed, so a written list of earlier revocations is useful after each re-consent. She should also inspect the tenant's actual grant. Some Microsoft Graph permissions overlap, and a grant may include permissions beyond those the connector now requests, so revoking only the currently requested ones may not be enough.